"Shared with you" is a tab in the Projects section of Claude that lists the projects other people have shared with you, so collaborative work is easy to find. Alongside it, you receive an email notification when someone shares a project, telling you about the new project and your permission level. Project sharing is available for classic projects on Team and Enterprise plans, where admins have it enabled.